A pub-quiz generator has all its prompts tuned for Claude Haiku 5.5, and its infrastructure sits on AWS. The host app should raise Claude's effort for the final tie-breaker round without losing the cached conversation so far.

Per-message effort fits: an empty `system` message sets `output_config.effort` for later turns, with the `mid-conversation-output-config-2026-07-01` beta header. Of the three AWS options, only Claude Platform on AWS lists it for Claude Haiku 5.5, and the same holds for Claude Opus 5 and Claude Sonnet 5.5. Neither Amazon Bedrock nor Amazon Bedrock (`bedrock-runtime`) includes those three.

The full beta list on Claude Platform on AWS is Claude Fable 5.2, Fable 5.1, Opus 5.6, Opus 5.5, Opus 5, Sonnet 5.6, Sonnet 5.5 and Haiku 5.5. On Claude Haiku 5.5, `thinking: {"type": "disabled"}` makes the change return a 400 error, so the app omits `thinking` or sends `thinking: {"type": "adaptive"}`.